**Containers are healthy, so is my self-hosted Claude Managed Agents upgrade done?**

*Compose finished without complaints. I'd like to reopen client traffic and replace some exposed secrets that we've been postponing.*

Run one functional check first. Start a new session on the upgraded server and ask the agent to run a command. The upgrade of self-hosted Claude Managed Agents counts as working when that command runs, and the same test applies on Docker Compose and Kubernetes.

Keep your clients from sending messages until the check passes. Once it does, let them resume, and then complete the changes that had to wait for the upgrade, such as replacing those exposed secrets. If the command doesn't run, troubleshoot the upgrade instead.